Brand consistency and hours of manual work saved are the two benefits claimed in the Claude marketplace listing for a plugin that turns business goals into omnichannel campaigns "in seconds." As the listing tells it, the user supplies the goals and receives a data-backed omnichannel strategy that comes with ready-to-use layouts as well as text. The plugin described in these terms is Intuit Mailchimp.